**Q: Is fine-grained tool streaming portable across clouds? I'd like to enable it globally in our Claude client and forget about it.**

Mostly, with one place to test first. Fine-grained tool streaming is generally available on the Claude API, Claude Platform on AWS, Amazon Bedrock, Google Cloud Vertex AI and Microsoft Foundry.

On Bedrock, documented support and observed behavior have differed. The docs list the `eager_input_streaming` field for all models, yet older deployments have returned a 400 when it was sent: Claude Opus 4.5 and 4.6, Claude Sonnet 4.0 and 4.5, and Claude Haiku 4.5. If your client reaches any of those models through Bedrock, make the field something you can switch off per deployment, and try it on each before relying on it.